Ravi develops firmware under WSL and keeps his build output on the Windows side. Each time Claude clears a folder such as `/mnt/c/out`, the session stops with `Dangerous rm operation on mounted drive path`, although he already has an allow rule for `rm`.

That message is Claude Code's mounted drive prompt. It appears on macOS, Linux, and WSL when a recursive `rm` targets certain mounted drive paths, and an allow rule doesn't remove it. An environment variable does. Ravi sets `CLAUDE_CODE_DISABLE_MOUNTED_DRIVE_RM_PROMPT` to `1` in his shell and launches Claude Code from that same shell:

```bash
export CLAUDE_CODE_DISABLE_MOUNTED_DRIVE_RM_PROMPT=1
claude
```

He should still expect an occasional prompt. In Manual mode with an allow rule for `rm`, a target outside his working directories, a target with a `*`, or a critical path such as `/mnt` itself still asks, without the mounted drive reason.